An invoice for a real-estate analysis agent shows the same server tool charges twice for one user question. Claude had run the tools, written two paragraphs, and then refused. The agent's retry discarded that text and began again on another model.

Fallback credit, a beta feature of the Claude Messages API (`fallback-credit-2026-07-01` on both requests), lets the second model pick up where the first stopped. Read `fallback_has_prefill_claim` in the refusal's `stop_details`. If it is `true` and server tools have run, the refusal's `fallback_credit_token` works only on a retry that continues the partial response. Any retry that doesn't continue can run and bill those tools again.

To continue, append the refused `content` as one assistant message at the end of `messages`. Leave out tool calls that have no result, trim the trailing whitespace, and send the token. Server tools that already ran don't run again.